**Is PDF prep for Claude summaries Python-only?**

*Our backend is Ruby with one Rust service. Do I need a Python sidecar running `pypdf` just to pull text from contracts?*

You don't. The examples in Anthropic's legal summarization guide use a PDF text extraction library in each of eight languages:

| Language | Library |
| --- | --- |
| Ruby | `pdf-reader` |
| Rust | `pdf-extract` |
| Python | `pypdf` |
| TypeScript | `pdf-parse` |
| C# | `PdfPig` |
| Go | `github.com/ledongthuc/pdf` |
| Java | `org.apache.pdfbox:pdfbox` |
| PHP | `smalot/pdfparser` |

For your stack, that means `pdf-reader` in the Ruby app or `pdf-extract` in the Rust service. The library converts the PDF's contents to text, and the example then removes page numbers and extra whitespace before the text goes to Claude.